During a cleanup, someone on a bike-share maintenance team deleted a request header that looked obsolete. The service that turns mechanics' notes into JSON repair records began getting 400 errors from the Claude API straight away.

The deleted line was the `structured-outputs-2025-11-13` beta header. The service still sends its schema in `output_format`, the field from the structured outputs beta. That API field is deprecated and works only when the beta header accompanies it. Without the header, the API answers with a 400 error.

There are two ways out. Restoring `structured-outputs-2025-11-13` gets the old request working again, though it keeps the service on a deprecated field. The lasting fix is to move the schema from `output_format` into `output_config.format`, the current home for JSON outputs, which make Claude's response follow a schema. That field requires no beta header, so the header can stay deleted once the schema has moved.